A junior advisor asks for a brief on a new client, and none of the private-fund platforms recognize the name. He expects Claude to hunt through the firm's two portfolio systems until the family turns up. The alts-brief skill in Anthropic's Claude for Financial Advisors plugin forbids that. With tools for more than one of Orion Connect, Envestnet and Addepar, Claude asks which is the book of record once the alts reads return, whether with a match, `NOTHING FOUND` or a failure, and before any Step 2 liquid-book read goes out. If no alts read identified the household, Claude asks with the name as given, and the read sent to the named platform settles identity. Checking one platform and then the other, guessing, and merging two platforms' liquid figures are all ruled out, because where the liquid book sits is the advisor's to say.